**If a session tops out at 25 child threads, how can a workflow run use dozens? And do advisor calls eat into the 25?**

Both are exempt. A Claude Managed Agents (beta) session can have at most 25 child threads, but advisor threads and the threads of a dynamic workflow run don't count toward that limit. Workflow runs have their own server-set thread limits. For other child threads, such as subagents the coordinator delegates to directly, going idle doesn't free a slot: an idle thread counts until it is archived. Archive one that you no longer need with `POST /v1/sessions/{sid}/threads/{tid}/archive`, or in the Python SDK:

```python
client.beta.sessions.threads.archive(thread_id, session_id=session_id)
```